**Seeing an MCP App render with nothing to host**

Not every first look at interactive UI in Claude requires putting a server on the internet. Adding a server by URL makes Claude connect from Anthropic's infrastructure, which rules out `localhost`, but the desktop app's configuration file offers a second way in. A developer can use that file to connect a ready-made server running on their own machine to Claude Desktop. The ready-made servers for this purpose are the finished examples that come from the MCP Apps SDK.